Playbooks, in the AirOps marketing content platform, are execution instructions that give agents dynamic, adaptive behavior. When an AirOps agent runs, Claude interprets the playbook, decides which AirOps tools to call, and executes across sections rather than following a rigid sequence. Playbooks are part of the agent runtime that AirOps built on Claude and the Claude Agent SDK, a collection of tools for building agents on top of Claude Code.